An auction house runs its Ruby lot-description writer on Claude Sonnet 4.6 with a fixed allowance of tokens for reasoning. A trial on Claude Sonnet 5 gets a 400 on every request, though only the model was changed.

The allowance is the `budget_tokens` setting, sent as `thinking: { type: "enabled", budget_tokens: N }`. Its status differs by model:

- Deprecated on Opus 4.6 and Sonnet 4.6.
- Removed on Opus 4.7+, Sonnet 5+ and Fable / Mythos 5/5.1/5.2, where a request that sends it gets a 400.

That explains why the move from Sonnet 4.6 to Sonnet 5 broke the tool. All of these models use adaptive thinking, so in the Anthropic Ruby SDK the fix is to drop the budget from the `client.messages.create` call and pass:

```ruby
thinking: { type: "adaptive" }
```

The same change suits the Sonnet 4.6 code, where the budget is already deprecated.